Claude Sonnet 4.6, Claude Sonnet 4.5, Claude Sonnet 4 and Claude Haiku 4.5 all treat a Messages API request with no `thinking` field as a request to run without thinking. Claude Sonnet 5.6 reads that same omission differently: it runs with thinking. Because the request is valid on Claude Sonnet 5.6, the API reports no error, so changing only the model ID alters behavior without any failure to flag it.